Gabriela plans studies at a sponsor company. For an upcoming protocol meeting she needs to see how her company's own trials are doing, and she needs to know which endpoints other sponsors chose in the same indication. So far that has meant an export from one system and an afternoon of manual searching in another.

Claude for Life Sciences has two connectors for clinical operations and regulatory work, and each links Claude directly to one of those sources. The Medidata connector, from a leader in clinical trial solutions, connects Claude to her organization's Medidata platform data. The ClinicalTrials.gov connector gives Claude access to the NIH/NLM registry of 500,000+ clinical studies, where it can search trials, analyze endpoints and support research operations.

Gabriela uses Medidata for the internal view and ClinicalTrials.gov for the endpoint comparison, asking both in natural language.